Priya manages access for an Enterprise organization that uses custom roles. She built a role for contractors, and they now want Claude to coordinate their tasks as parallel threads. That is Projects, in public beta, and a member on a custom role needs six permissions to use it.

She opens the role at **Organization settings > Roles** (claude.ai/admin-settings/roles) and turns on:

* **Chat section**: **Chat**, **Code execution and file creation**, **Chat and Cowork unified**, and **Projects**
* **Claude Code section**: **Claude Code** and **Claude Code cloud sessions**

Some contractors hold **Standard** or **Chat** seats, and Priya first assumed they could skip the Claude Code section. They can't: members on those seats need **Claude Code** and **Claude Code cloud sessions** as well.